A screenplay-feedback service resends declined requests to a backup Claude model. The first attempt is well formed and comes back as a refusal, yet the second attempt fails with a 400 error that names one of the request's fields. The developer never changed that field, so the failure looks strange.

This comes from how client-side fallback works. The beta SDK middleware on Claude Platform retries a refused request on listed fallback models, and the retry carries the original request's settings. The fallback model might not accept all of them.

The repair goes on the fallback entry, meaning that model's item in the fallback list. The developer reads the field name from the error and gives that field a different value on the entry, or sets it to `null` to remove it. One limit applies to streams: the TypeScript, C#, Java, and Ruby SDKs apply only `model` and `speed` from an entry there.